**Getting narrower citations from long documents**

When each citation of a long search result quotes the entire document, the cause is how the text was divided. In the Claude API, a search result citation identifies the blocks that it covers with `start_block_index` and `end_block_index`, and its `cited_text` contains exactly those blocks' text. A document sent as one block can only be cited whole. For tighter boundaries, break it at logical points, such as one topic per piece, and send the pieces as separate text blocks in the `content` array of the `search_result` block.